**Design note: a version history panel backed by Microsoft Foundry**

**Goal.** An internal tool shows the versions of whichever skill a user selects. The team reaches Claude through Microsoft Foundry.

**Endpoint.** The panel calls List Skill Versions, `GET /v1/skills/{skill_id}/versions`, which covers one skill per request. The selected skill's unique identifier fills the `skill_id` path parameter. It is stored as a plain string with no pattern or fixed width, because ID format and length may change over time.

**Request shape.** On Foundry the host is built from the resource name, the route is prefixed with `/anthropic`, and the credential is sent in an `api-key` header:

```bash
curl https://$ANTHROPIC_FOUNDRY_RESOURCE.services.ai.azure.com/anthropic/v1/skills/$SKILL_ID/versions \
    -H 'anthropic-version: 2026-10-21' \
    -H "api-key: $ANTHROPIC_FOUNDRY_API_KEY"
```

The backend therefore needs two configuration values, `ANTHROPIC_FOUNDRY_RESOURCE` and `ANTHROPIC_FOUNDRY_API_KEY`, plus the skill ID chosen at run time.

**Error handling.** List Skill Versions defines two specific error codes, `organization_on_hold` and `claude_code_key_creator_not_member`. Each arrives with HTTP status 400, and the code itself is the value of `error.details.error_code` in the response body. The backend logs that field alongside the status, since a bare 400 doesn't separate the two cases. A fallback branch handles everything else, because any method can also return the general HTTP errors.